An evaluation score that rose from 2.32 to 3.92 shows how much difference one line can make to output quality when prompting Claude. The only change behind that gain was restructuring the prompt's opening line so that it was clear and direct, turning a question into an instruction that began with "Generate." These scores belong to the meal plan example in Claude Academy's course on Claude with Google Cloud's Vertex AI.